**External use in the Cyber Verification Program**

External use, in Anthropic's Cyber Verification Program (CVP), means security work for an organization's customers, or a product those customers use. Each service or product needs its own approval. An organization can apply in the Verification Portal (portal.anthropic.com/programs) once it has been approved for a CVP tier, and not before. Services and products approved under the Anthropic Cyber Defender Partner Addendum must meet the Anthropic Cyber Defender Program Requirements.